**How to try the Claude Code reference dev container**

A dev container is an isolated, Docker-based environment that runs your terminal and build tools while you edit files as usual. The `anthropics/claude-code` repository on GitHub includes an example one under `.devcontainer`. It combines the Claude Code CLI with an egress firewall, persistent volumes and a shell based on Zsh. Treat it as a working demonstration of how those pieces fit together; it is not maintained as a base image.

To run Claude Code in it:

1. Install VS Code and the Dev Containers extension.
2. Clone `https://github.com/anthropics/claude-code` and open the clone in VS Code.
3. Click **Reopen in Container** when the prompt appears. You can also run **Dev Containers: Reopen in Container** from the Command Palette.
4. Wait for the container to finish building, then open a terminal with `` Ctrl+` ``.
5. Run `claude` to sign in and begin your first session.

While you explore, read `init-firewall.sh`. This script is the egress firewall: outbound network traffic is limited to the destinations it allows. A firewall inside a container needs extra permissions, so the reference adds the `NET_ADMIN` and `NET_RAW` capabilities through `runArgs`. Claude Code itself needs neither the script nor those capabilities, and you can rely on your own network controls instead.

Two routes lead from the example to your own project. To adopt the whole configuration, copy the `.devcontainer/` directory into your repository and adjust the Dockerfile for your toolchain. If your project already has a dev container, add only the Claude Code Dev Container Feature, which installs Claude Code into any dev container.